**Setting a migration deadline for a deprecated model on Agent Platform**

A deadline copied from the Claude API schedule could be wrong for a workload that runs on Claude Models on Google Cloud (Google managed). Take Claude Opus 4.1 (`claude-opus-4-1@20250805`), which is marked deprecated there: its dates on this offering come from Google and can differ from those on the Claude API. The date to plan around is the current retirement date shown on Google Cloud's page titled "Anthropic Claude models on Agent Platform".